**A 400 error after changing the system prompt**

A request can be rejected with a 400 error on the Claude API if it changes the system prompt while returning a thinking block from an earlier reply. The acceptance of such edits in Anthropic's cache measurements of October 2026 is no guarantee: there, with `prefix_mismatch_behavior` unset, thinking blocks that failed were allowed through. On Claude Haiku 5.5, Claude Sonnet 5.5, Claude Opus 5.5 and Claude Fable 5.1, the same edit can fail, and the mechanism responsible is the prefix check on thinking blocks.